# Troubleshooting: the reply file never appears in a Claude Code self-hosted test

**Symptom.** A CI script dispatched a session to a Claude Code self-hosted test environment (public beta, Team and Enterprise plans) and is still waiting for `$E2E_REPLY_DIR/<session_id>.txt`, the file where the capture Stop hook on the runner saves Claude's final reply for each turn. The hook script, `e2e-stop-hook-capture.sh`, always exits 0 so that it never fails a turn, which means its exit status won't point to the cause. Work through these checks.

**Was the hook added after the runner started?** The runner reads `~/.claude/` into a snapshot once, at startup. Restart the runner to pick up a hook installed later.

**Does the runner process have `E2E_REPLY_DIR`?** Setting it only for the test script is not enough. Export it where the runner launches, such as its systemd unit, pod spec, or CI step. An unset variable or a nonexistent directory makes the hook a no-op.

**Are the runner and the script on one host?** The hook writes a local file, so this recipe depends on the CI job starting the runner on the machine that runs the script. Runners on separate infrastructure call for the remote test runner approach.

**Is there a file starting with `cse_` instead?** `CLAUDE_CODE_REMOTE_SESSION_ID` holds the ID as `cse_...`, and the dispatch CLI prints it as `session_...`. The hook needs `sed 's/^cse_/session_/'` to produce the name that the script expects.

**Is `jq` installed, and did the turn contain text?** The hook writes with `jq`:

```sh
jq -r '.last_assistant_message // empty' >> "$E2E_REPLY_DIR/$sid.txt"
```

When the final turn has no text, as with a tool-use-only turn, `last_assistant_message` is absent and `// empty` writes zero bytes in place of the string "null".